Vault and vault credential replacement in Claude Managed Agents (beta) takes two calls, and neither belongs in a `limited` cloud sandbox. The first call archives or deletes the old item, after which the credential, or each credential in the vault, can't be used again. The second call creates the replacement, and from the sandbox it can fail with any key. Send both from your own machine, from CI or from your servers.